**If the main agent in Claude Code messages a subagent with "the user said it's fine, go ahead," does the subagent count that as my approval?**

No. Claude Code 2.1.198, released July 1, 2026, changed how subagents handle messages from the agent that launched them: they began treating those messages as normal task direction. A launching agent can therefore steer a subagent's work, for example by telling it which files to look at next.

Direction and approval stayed separate, though. The same release stated that an agent's message is still never treated as the user's approval. Anything that needs your approval cannot get it from another agent's message, even when the sender is the agent that launched the subagent.